# Troubleshooting: a custom hillclimb results page disagrees with `report.html`

**Symptom.** In the `claude-api` skill's hillclimb workflow, which grades variants of an application over successive rounds, a results page that you generated shows different scores from the `report.html` produced by the report builder.

**Check 1: was the builder run first?** The order is builder, then custom page. The builder writes `trajectory/scores.tsv`, which the custom page depends on. Run the builder and regenerate your page afterwards.

**Check 2: is any figure hard-coded?** No number on a results page is typed by hand. Each one is calculated from the run's files:

- `results.jsonl`
- `_state.json`, for the split and the best variant
- `errors.jsonl`
- `vN/change.*`

Replace any literal in the generator script with a calculation over these files.

**Check 3: where do per-case scores come from?** They should be read from `trajectory/scores.tsv`. The exception is a machine with neither `node` nor `bun`, where the builder cannot run. In that situation, derive the scores from `results.jsonl` using the builder's own method.

**Check 4: how is the mean taken?** The builder averages in two stages. It first averages each case over its reps (repeated attempts) whose status is ok, and then averages those per-case values across cases. Pooling all reps into one average can give a different result when cases have unequal numbers of ok reps. Including attempts without ok status departs from the method as well. Errored and truncated attempts are counted beside the means and never inside them.

Once the page uses the same files and the same two-stage mean, its numbers agree with `report.html`.